**Worked Example: A Week of Requests to the Meeting.ai Plugin**

Meeting.ai, a plugin in the Claude marketplace, lets people record their meeting notes, read them and share them with Claude. The plugin includes skills, which are named components that each describe when they should be used. This example follows an imagined project lead through a week and matches each request to the skill whose listed description covers it.

On Monday she wants Meeting.ai to join a Google Meet call and take notes. That request falls under `meeting-ai-record-meeting`, which is for recording, joining or taking notes for online meetings on Zoom, Google Meet or Microsoft Teams. When she later asks whether the recording is done, the same skill applies. It would also apply if she wanted to stop a recording or have one transcribed.

On Wednesday she asks about the action items from that call and then about her tags. Both questions match `meeting-ai-overview`, the skill for questions about meetings, notes, transcripts, action items, contacts, Drive files, exports, tags, sharing or workspaces in Meeting.ai. A general question about what Meeting.ai can do belongs to it as well.

On Friday she wants Monday's notes tightened, the meeting renamed, and three of the week's meetings combined into a weekly digest. All three tasks fit `meeting-ai-edit-notes`. Its description covers editing, rewriting, tightening and restructuring a meeting's notes, renaming a meeting, and merging several meetings, whether the result is one summary, a weekly digest or a project recap.